**What are the steps to get an Anthropic program working for my end customer?**

*New to this. Our app calls the Claude API on behalf of client companies. What's the overall flow if a client wants an Anthropic program like the Cyber Verification Program to apply through us?*

The work is split between you and the client. You create an enrollment link for their user profile, which is the Claude API record representing that end customer, and hand them the link. They open it and link the user profile to their own Anthropic organization in the Verification Portal at `portal.anthropic.com`. That portal is also where organizations apply to programs. On some cloud platforms there is one more task on your side: you have to link your cloud accounts as well.